Viktor maintains a Windows installer project. To test against a staging folder, he had overridden a system path variable in the repository's Claude Code settings. After an update, the override is no longer applied.

On Windows, Claude Code 2.1.285 (September 29, 2026) changed what the `env` block, which sets environment variables, can do in project and local settings. From those two places it no longer sets `ALLUSERSPROFILE`, `SystemDrive`, or the `CommonProgramFiles` variables. They must be set in user settings or managed settings instead.

Viktor moves his `ALLUSERSPROFILE` entry out of the project's settings and into the `env` block of his user settings. Putting it in local settings would not help, because those are covered by the same change. If the whole team needs the override, an administrator can place it in managed settings.